One Claude Platform organization serves the European clients of a trade-show lead-capture app, and another serves the Asian ones. Both will offer no-retention service. The European side has finished splitting its traffic and wants to sign today, leaving the other side for next month.

That plan can go wrong. A platform that offers zero data retention (ZDR) from more than one organization separates eligible traffic from other traffic in all of them before accepting the **Platform Zero Data Retention terms**. Accepting in one linked organization can also turn on ZDR in the others, and accepting too early can give ZDR to customers who aren't eligible.

The signature therefore waits until the Asian organization's traffic is separated too. After that, the terms are accepted in each organization, unless the organizations are linked.